Four long itinerary jobs are in flight at a sailing-charter planner, and the developer needs to ship better instructions today without changing the rules under those jobs.

On Claude Managed Agents (beta), `agents.update()` behaves this way already. An update that changes the agent creates a new version under the same agent ID, so stored IDs stay valid. Who gets the change depends on the session:

- Sessions already created keep the version they started with, so the four jobs finish on the old instructions.
- New sessions that don't pin a version use the new one.
- New sessions from code that pins a version stay on that version until the pin is edited to the new one.

The last case deserves a search through the planner's codebase after each update. The SDK sets the `managed-agents-2026-04-01` beta header automatically on `client.beta.agents.*` calls.